`fallback_credit_token`, in the `stop_details` of a Claude refusal, can be `null` even when the model supports the fallback credit beta. Three situations rule a token out: the request belonged to a batch, the request turned on `resumption` (in which case you resume on another model), or the refusal followed a tool call that didn't match your schema. Two requirements apply as well. The request must have read cached tokens or produced output that another model can continue, and the refusal must satisfy any extra conditions of its category.